Mei administers a handful of Linux servers and has a working chat script built with default settings. Now she wants Claude to run shell commands for her, and she cannot see where settings such as tools and permissions go.

In the Python Agent SDK, `ClaudeSDKClient` is configured with a `ClaudeAgentOptions` object. Mei builds the object first and hands it to the client through the `options` argument when she opens the `async with` block. Here `allowed_tools=["Bash"]` lists the Bash tool as allowed, and `permission_mode="acceptEdits"` sets the permission mode:

```python
import asyncio
from claude_agent_sdk import ClaudeSDKClient, ClaudeAgentOptions


async def main():
    options = ClaudeAgentOptions(allowed_tools=["Bash"], permission_mode="acceptEdits")

    async with ClaudeSDKClient(options=options) as client:
        await client.query("Report how much disk space is free")
        async for message in client.receive_response():
            print(message)


asyncio.run(main())
```

The argument is optional, which is why her earlier `ClaudeSDKClient()` ran without it. To change the permission mode later in the session, she can call `await client.set_permission_mode(mode)`.